`significant` is an optional boolean on `SplitScore`, the score object in the hillclimb state schema (v2) behind the Claude API skill's eval reports. It records whether the score is significant relative to the baseline variant. Setting it to `false` changes how the report draws the number: the score is greyed out and receives a badge reading "within noise".

```json
{"score": 0.66, "n": 50, "significant": false}
```